A platform that has suspended or blocked a customer's account on its own service can state this on the customer's Claude API user profile (beta): the values `active`, `suspended` and `blocked` belong to the `account_status` field. Whether the customer is a person, a company, a non-profit or a government is recorded as `individual`, `business`, `non_profit` or `government` in the `entity_type` field. Both fields are optional and sit inside `external_user_details` in the body of `POST /v1/user_profiles`.

```json
{ "external_user_details": { "entity_type": "non_profit", "account_status": "suspended" } }
```